**Q: I'm on an annual Claude plan. Do I get a year of API credits up front, and can I save unused ones for a big project later?**

No on both counts. The API credits for Max, Ultra, and Team plans refresh each billing cycle, with new credits arriving shortly after your plan payment goes through. On annual plans, the credits arrive monthly instead of as one yearly sum. They also don't roll over: whatever you haven't spent expires at the end of each billing cycle. The Billing page in the Claude Console lists each credit's amount and expiry date, which helps when scheduling a larger project.